A worked example of triaging a 7-lead list, complete with a draft and slot proposal, is in `reference/examples/happy-path-triage.md`. Edge cases (stale data, zero leads, pipeline disambiguation, customer contamination) are handled in `reference/gotchas.md`, while HubSpot field names, scoring weights and ICP defaults sit in `reference/hubspot-scoring.md`. Together these are the three reference files of `lead-triage`, the skill in Anthropic's Small Business plugin that scores and ranks inbound HubSpot leads.